**Windows and the Claude Code self-hosted runner**

*Q: We're mostly a Windows shop, servers and laptops alike. Does that rule out Claude Code self-hosted environments for us?*

It limits where the runner goes, and that's all. The runner is the process that executes Claude Code cloud sessions on your infrastructure, and its host must be a Linux or macOS host or container. Windows isn't supported as a runner host, so run the runner in a Linux container instead.

Your developers' laptops aren't affected by this limit. Sessions start from claude.ai in a browser, so a developer on a Windows workstation can still start one. Self-hosted environments are in public beta on Team and Enterprise plans.